The workspace, API key and rate limit endpoints of the Claude Admin API are available to Claude Console (Claude Platform) organizations. Claude Enterprise (claude.ai) organizations cannot use them. The IP allowlist endpoints follow a different rule: both Claude Console and Claude Enterprise organizations have access to them, in beta for each type.